**I left a Managed Agents workflow run paused over the weekend, figuring the clock stops during a pause. It came back with `timeout_error`. What happened?**

The clock doesn't stop. A workflow run in Claude Managed Agents, meaning one execution of the multi-agent program that an agent writes (dynamic workflows, beta), has a lifetime that keeps elapsing during a pause, whether the budget or an interrupt caused it. Once the lifetime is used up, the run ends with `timeout_error`, and that can happen to a paused run.

The default lifetime is 24 hours. The agent can set a different one, and no event reports the value it chose, so you can't read the lifetime from the event stream.